**Member invitations and other sensitive actions in Claude Console**

Inviting members counts as a sensitive action in a Claude Console organization. On January 7, 2027, actions of that kind were taken out of what one type of credential could do by default: the API key. Automation that depended on an API key to invite people was therefore affected by the change, which blocked sensitive actions for API keys by default.